No enclosing function surrounds the request in the TypeScript example of the Claude API quickstart, because the `await` is written at the top level of the file:

```typescript
import Anthropic from "@anthropic-ai/sdk";

const client = new Anthropic();

const message = await client.messages.create({
  model: "claude-opus-5-6",
  max_tokens: 1000,
  messages: [{ role: "user", content: "What causes a rainbow?" }]
});
```

The project holding such code is prepared with `npm init -y` and then `npm pkg set type=module`, both before the Anthropic TypeScript SDK is installed. The quickstart names the file `quickstart.ts`.